`error_max_turns` is the `subtype` of the result message that a Claude Agent SDK `query()` call yields when the task hits its turn limit, set with `maxTurns` in TypeScript or `max_turns` in Python. After yielding that message, `query()` raises an error, so put the loop in a try block if the container must exit cleanly. A task finishing within the limit gets `subtype` `success`.

```typescript
import { query } from "@anthropic-ai/claude-agent-sdk";

const prompt = process.env.TASK_PROMPT!;
try {
  for await (const message of query({ prompt, options: { maxTurns: 20 } })) {
    console.log(message);
  }
} catch (error) {
  console.error(error);
}
```